**An empty continue request on a paused thread**

On a message thread, continuing from a paused response with empty `messages` requires a resumption token. Three endings of `messages` have the same requirement: an incomplete `thinking` block, a server tool call, and a server tool result. Leave the token off any of these and the Claude API responds with a 400. Supply the token if you hold it, or move to the no-token recovery options if you don't. The code for this in Claude Platform's Resumable Messages beta is `resumption_token_required`.